The owner of a plant-care Q&A app asks the developer to jump straight to the cheapest Claude model available. An eval of sample questions with graded answers already exists.

The stepping-down method for the Claude API moves more slowly than that:

1. Sweep effort on the current model, running the eval at each setting.
2. Only if `low` passes the eval, drop one model tier.
3. Confirm which parameters and effort levels the new tier supports, reset effort to that tier's default, and sweep down from there.
4. Repeat one notch at a time, always against the eval.

If `low` fails on the current model, a tier drop is not justified. Skipping several tiers at once is outside the method, since model choice constrains the app's intelligence ceiling. When no cheaper tier remains, the model-selection lever is exhausted, and the developer should tell the owner so instead of inventing another step.